**Trimming a prompt for length. The "because..." clauses after each rule look like easy cuts. Safe to delete?**

Keep them. The motivation behind an instruction tells Claude more about your goals and helps it produce more targeted responses, since Claude can generalize from the explanation. This holds for current Claude models, including Claude 4.6 and later and Claude Haiku 4.5. Compare a bare rule with an explained one.

Less effective:

```text
NEVER use ellipses
```

More effective:

```text
Your response will be read aloud by a text-to-speech engine, so never use ellipses since the text-to-speech engine will not know how to pronounce them.
```

The longer version states the same prohibition, and it also reveals that the output will be spoken and why ellipses cause trouble there.